**Building a test fixture for a group rename**

Hannah, a QA engineer at a game studio, needs a fake server reply so that she can test a group-relabeling tool without touching the studio's real Claude Enterprise organization. She had been guessing at field names.

The tool calls the Claude API's beta Update RBAC Group endpoint (`POST /v1/organizations/rbac_groups/{rbac_group_id}`), which renames an RBAC (role-based access control) Group. Its example HTTP 200 response gives her a fixture:

```json
{
  "id": "rbac_group_012rppKaSVsmTo6NqRDXQXNF",
  "created_at": "2024-10-30T23:58:27.427722Z",
  "name": "Engineering",
  "role_ids": [
    "rbac_role_016J8xVtKpDq3Wy9ZmN2hR4s"
  ],
  "source_type": "direct",
  "type": "rbac_group",
  "updated_at": "2024-10-30T23:58:27.427722Z"
}
```

Seven fields appear: `id`, `created_at`, `name`, `role_ids` (an array of role IDs), `source_type`, `type` and `updated_at`. Hannah keeps `source_type` as `"direct"` in her success case, because groups provisioned by an identity provider (`"scim"`) cannot be modified via the API. The RBAC Groups API is available to Claude Enterprise organizations only.